**Q: Hi! I'm building on Managed Agents in Python and want to try a setup with several agents, and also narrow down threads by their status. My pinned SDK doesn't seem to have any of that. Which release should I look at?**

Look at version 1.13.0 of the Anthropic Python SDK, released on 2026-10-09. It added three things to Managed Agents: workflows, multiagent configuration and thread status filtering. Multiagent configuration relates to your first goal, and thread status filtering covers the second.

The only other feature in 1.13.0 was on the analytics side, where the release added types for the Chat and Cowork unified analytics metrics.